**What arrived in the Developer Console on May 10, 2024**

On May 10, 2024, a tool for generating prompts became available to people working with Claude, and the place to reach it was the Developer Console. That release was the prompt generator. Its date and location appear in the evaluation set of the Claude Cookbook's retrieval augmented generation (RAG) guide, which was published on July 2, 2024.